A hackathon organizer tears down the event's Claude API setup with Terraform afterward. In the draft configuration, the IDs of the CI identity pieces were pasted in as plain strings, which puts the teardown order at risk.

Order matters in Workload Identity Federation. The Claude API can't archive an issuer or a service account while a federation rule that isn't archived still refers to it. The rule has to go first.

With the Anthropic Terraform provider, setting `issuer_id` and `target.service_account.service_account_id` by reference makes Terraform destroy the rule before the issuer or the service account. Inside `anthropic_federation_rule`, the organizer replaces the literals:

```hcl
issuer_id = anthropic_federation_issuer.github.id
target = {
  service_account = { service_account_id = anthropic_service_account.ci.id }
}
```

In this code, `anthropic_federation_issuer.github` and `anthropic_service_account.ci` are the issuer and service account resources defined in the same configuration.